A server-sent event with an unrecognized name has been yielded by the Anthropic TypeScript SDK client since 2026-10-20, and from that date the tool helpers took any field of a tool definition. Both changes belonged to version 0.136.0. Updating a workspace's rate limits through the Admin API came in that version too, as did two new fields on analytics report pages, `has_more` and `data_refreshed_at`.